Forced tool use, meaning `tool_choice` of type `tool` or `any` in the Claude API, interacts differently with the two thinking modes. On models that accept forced tool use, such as Claude Opus 5, it is compatible with adaptive thinking. Combining it with manual extended thinking, which is configured as `thinking: {type: "enabled"}`, makes the request return an error.